Two directories, `/mnt/session/uploads/` and `/mnt/session/outputs/`, divide the file traffic in a Claude Managed Agents (beta) sandbox. The first receives the files that a developer mounts, meaning uploaded files attached to the session through its `resources` array, and they arrive as read-only copies. The second holds what the agent writes for retrieval, and its contents are exposed through the Files API, scoped to the session. On Amazon Bedrock, sessions get files without the Files API.